**The plugins and skills switch: effect on claude.ai**

The switch for plugins and skills under Policy in Organization settings governs what members of a Claude Team or Enterprise organization get in claude.ai. While it is off, members can neither add plugins nor use them, and the organization's own skills are off as well. Members who open Customize > Plugins, or Plugins if their sidebar shows that entry instead, find a notice that Skills is turned off, such as "Skills must be enabled in order to use plugins."